**Code review flagged 200 lines in our repo that map MCP objects into Claude request fields. The reviewer says this is already solved. Is it?**

Your reviewer is right. When an application manages its own Model Context Protocol (MCP) client connection, for instance to a local stdio server or to fetch MCP prompts and resources, the Anthropic SDK supplies client-side MCP helpers. These functions translate between MCP types and Claude API types, so the manual mapping code can go. They are designed to run alongside an MCP SDK for your language, such as the TypeScript MCP SDK, so keep that dependency. Your project needs both packages installed: the Anthropic SDK and the MCP SDK.